The e-book conversion desk at a public library lets Claude call format converters from a shell. As protection, the developer keeps a growing list of forbidden programs and refuses any command that begins with one of them. A colleague points out that a harmless first word followed by `;` and a second command passes the check untouched.

Commands sent through the Claude API bash tool (`bash_20250124`) are untrusted model output that the application executes itself, and a blocklist is not sufficient to secure them. The handler needs the opposite approach, an allowlist: it names the executables that are permitted, here just the converters, and refuses all others. It must also reject the shell operators `&&`, `|`, `;`, `` ` `` and `$()`.

These checks work alongside an isolated environment (container, VM or restricted user), timeouts, resource limits and a log of every command.